**Q: I'm new to long-running agents. If I switch on compaction in the Claude API, what does it actually solve for me, and will my agent then remember things the next time it starts up?**

Compaction is a general-purpose way to keep the context window lean. When the conversation crosses a token trigger, older turns are replaced by a summary that covers dialogue and tool results together. The important content survives in summarized form, so the agent keeps working in situations where it would otherwise be cut off by the context limit or swamped by accumulated tokens.

It has two limits. Compaction doesn't give verbatim fidelity on specifics, so fine details can disappear from the summary. It also doesn't persist anything across sessions. For recall in a later session you need memory, where the agent writes notes to persistent external storage.